**If I mention @Claude in Slack, how does it know whether I want code written? And what if it doesn't pick up on that?**

The Claude app for Slack makes that determination from your message. When you mention @Claude, Claude reviews what you wrote to decide whether it is a coding task. If it is, a new Claude Code session is created automatically. You aren't limited to the automatic decision, because you can also manually tell Claude to handle a request as a coding task. Anthropic described this routing when it introduced the Claude Code and Slack integration on December 8, 2025, in beta as a research preview.